`docker compose stop tunnel-client` stops the tunnel client in a Docker Compose install of a Claude Enterprise MCP tunnel, and `docker compose down` then removes the containers. During tunnel removal, run both in the install's deployment directory:

```bash
docker compose stop tunnel-client && docker compose down
```

Also remove any daily renewal of this install from the host's schedule. If `docker compose ls -a` shows other projects from this directory, repeat the stop command for each one, adding `-p <name>` after both uses of `docker compose`.